A gardening app receives a leaf photo as raw bytes and wants Claude Opus 5.6 to say what it shows. The picture has no web address to point to, so it must travel inside the request.

The Messages API's `base64` image source covers this case. Encode the bytes as a base64 string, then put an `image` block and a `text` block in the `user` message's `content` array. The `source` names the encoding, the `media_type` and the `data`. In Python, for a JPEG:

```python
import anthropic
import base64

with open("leaf.jpg", "rb") as f:
    image_bytes = f.read()
image_data = base64.standard_b64encode(image_bytes).decode("utf-8")

message = anthropic.Anthropic().messages.create(
    model="claude-opus-5-6",
    max_tokens=1024,
    messages=[{
        "role": "user",
        "content": [
            {"type": "image", "source": {"type": "base64", "media_type": "image/jpeg", "data": image_data}},
            {"type": "text", "text": "What is in the above image?"},
        ],
    }],
)
```

Other supported media types are `image/png`, `image/gif` and `image/webp`.